A DevOps chat bot in Go already runs on the Claude API's beta tool runner, the Go SDK helper that executes tool calls and continues the conversation automatically. A new requirement arrives: restarting a service needs an on-call engineer's go-ahead. The developer has read that approvals are a reason for a manual loop and dreads rewriting everything.

Code that already uses the tool runner has a smaller option, which is to gate approvals in the tool's handler. The handler is the function that runs when Claude calls the tool, such as the one passed to `toolrunner.NewBetaToolFromJSONSchema`. In the restart tool's handler, the bot asks the engineer before doing anything and denies the tool call there if the answer is no. The runner and the other tools stay as they are.